HubSpot portal readiness is a check in the `smb-onboard` skill of Anthropic's Small Business plugin, made before `lead-triage` runs as the prove-value recipe (the first real run during onboarding). Claude is told to count contacts with one `search_crm_objects` call, with limit 1, and read `total`. If the total is zero, Claude says so in one line, offers `manage_onboarding` with action `SET_GOAL` to start HubSpot's own setup, and runs the recipe only once contacts exist, or on a pasted lead list if the owner prefers.